After an afternoon refining a landing page for his cycling shop, Henrik wonders whether a bolder look would work better. He has been taking screenshots as a backup, worried that a redesign will wipe out what he likes.

Claude Design doesn't have version history yet, but Henrik can ask in the chat beside the canvas for his work to be kept. He types:

"Save what we have and try a completely different approach."

Claude Design saves the current project and confirms where it's saved. Henrik can then explore the new direction without losing the first page, and he can reference the earlier iteration in the conversation when he wants to come back to it. Claude Design is on by default on Free, Pro, Max, Ultra, Team, and Enterprise plans.